**Six changes that a Terraform plan flags**

Some edits are easy to overlook in a plan. Six of them now draw a warning: a scheduled deployment left without a budget, `enabled` cleared on a Claude Tag channel or workspace, a telemetry destination widened to every AWS Region, prompts and responses possibly going to a new host, prompts and responses exported from all workspaces, and the Compliance API switched off. The warnings do not make a previously passing run fail. They were introduced on 2026-12-18 in release 0.4.0 of the Anthropic Terraform provider.